**`ALLOWED_HOSTS` and the example `is_allowed()`**

`is_allowed()` (`isAllowed()` in TypeScript) is the example URL test for Claude's beta browser toolset, and it isn't production grade. It accepts `about:blank` in any letter case. It also accepts `http` and `https` URLs whose host equals a name in `ALLOWED_HOSTS` or ends with a dot plus that name.

```python
import re
from urllib.parse import urlsplit

ALLOWED_HOSTS = ("example.com", "iana.org")
SCHEME_PREFIX = re.compile(r"[a-z][a-z0-9+.-]*:", re.IGNORECASE)

def is_allowed(url: str) -> bool:
    if url.lower() == "about:blank":
        return True
    with_scheme = url if SCHEME_PREFIX.match(url) else f"https://{url}"
    try:
        parts = urlsplit(with_scheme.replace("\\", "/"))
    except ValueError:
        return False
    host = parts.hostname or ""
    listed = any(host == name or host.endswith(f".{name}") for name in ALLOWED_HOSTS)
    return parts.scheme in ("http", "https") and listed
```